# Troubleshooting: identifying which Claude product an account belongs to

**Symptom.** A team says it has "Claude through AWS" but is unsure which console manages it, who bills it, or whether it is an API platform.

**Cause.** Claude is sold as several distinct products, and three of them involve AWS.

**Diagnosis.** Match the account against these four offerings.

1. **Claude Platform on AWS** is the Claude API platform with billing through AWS Marketplace. Anthropic operates it, and it provides the full Anthropic platform, including the Messages API, Agent Skills, code execution and beta features. Management happens in the AWS Console and in the Claude Console at `platform.claude.com`, which is accessed through the AWS Console.
2. **Claude in Amazon Bedrock** is an AWS-native service. Charges count as AWS service usage, and the Amazon Bedrock console manages it.
3. **Claude Enterprise procured through AWS Marketplace** is a plan for claude.ai, the Claude chat product. It is not an API platform. It is managed at claude.ai, and its account and migration behavior differ from those of Claude Platform on AWS.
4. **Direct Anthropic accounts** cover the first-party Claude API and claude.ai plans that Anthropic bills. They are managed in the Claude Console and at claude.ai.

An AWS Marketplace purchase alone does not settle the question, since offerings 1 and 3 both go through it. Use of the Claude Console is also ambiguous, because offerings 1 and 4 share it.

**Further clue.** API keys tell the two AWS API offerings apart. One uses a Claude Platform on AWS API key and the other an Amazon Bedrock API key. AWS IAM with SigV4 request signing works on both, so it does not distinguish them.